Diego uses the fast, efficient model in Claude Code for small chores such as renaming files and fixing typos. When he enters plan mode he finds that Sonnet is doing the planning. His admin is about to tighten the list of permitted models, and Diego wonders what will happen then.

This is expected behavior: Claude Code's `haiku` alias uses Sonnet in plan mode. On the Anthropic API and Claude Platform on AWS, if the `availableModels` setting blocks the Sonnet version he would plan with, plan mode uses the newest allowed Sonnet version instead. That substitution holds only as long as the `haiku` alias itself is allowed. If no version qualifies, plan mode uses Haiku.

To keep Sonnet planning, Diego should ask his admin to allow the `haiku` alias together with at least one Sonnet version.